Of the three request-count headers that an OpenAI rate-limit parser expects, two survive a move to the Claude API unchanged and one does not. With Anthropic's OpenAI SDK compatibility layer, which accepts calls from official OpenAI SDKs, the remaining count still comes in `x-ratelimit-remaining-requests` and the reset value in `x-ratelimit-reset-requests`, each with full support. The ceiling is the exception. A parser that asks for `x-ratelimit-limit-requests` gets nothing, because that header is never sent; the request limit has to be read from `x-ratelimit-requests`.